Suspicion is sufficient grounds to act on a Claude Enterprise MCP tunnel credential. A team that believes a setup token or connect token was copied, but cannot confirm it, has reason enough to begin. So does a team that comes across either token in a location readable by others, with no sign of theft. Both situations call for the MCP tunnel leak response.